In Anthropic's claude-for-legal repository, the `aia-generation` skill devotes part of its AI impact assessment intake to accuracy and failure. Claude asks for the system's known or estimated error rate and what testing has been done. It also asks what happens when the AI is wrong, specifically whether the error is surfaced, logged and corrected. A last question covers bias testing: whether any has been carried out, and against which demographic groups.